**The effective spend limit in Claude Enterprise**

An effective spend limit is the limit that actually applies to one member's spend in a Claude Enterprise organization. The Spend Limits API, available only to Claude Enterprise organizations, resolves it from a hierarchy of scope levels. The most specific level is the per-user override, a limit set for one person. A member who has no override inherits a limit: the one configured for their group, where the organization uses group-based limits, the one for their seat tier, or the organization-wide default.

Group limits deserve care, because the name suggests a shared pot. A group spend limit is a default applied to each member separately. Every member who inherits it is gated against their own spend, and no pooled group budget exists. If eight people inherit one group limit, heavy use by one of them does not reduce what the other seven may spend.

The resolved result is visible through `GET /v1/organizations/spend_limits/effective`. The response has a row for every current member, holding the effective limit, the period-to-date spend, and a `source` field that names the level the limit came from:

| `source` level | Meaning |
| --- | --- |
| `user` | A per-user override |
| `seat_tier` | The member's seat tier |
| `rbac_group` | The member's group |
| `organization` | The organization-wide default |

These scope types form an open set. Programs should let an unrecognized value fall through and continue.

Overrides take priority over inheritance. `POST /v1/organizations/spend_limits` pins a member to a chosen limit whatever they would have inherited. Removing the override with `DELETE /v1/organizations/spend_limits/{spend_limit_id}` puts the member back on the inherited limit, and when nothing exists to inherit, the member becomes unlimited.